A second install is how a running MCP tunnel deployment in Claude Enterprise moves to a different certificate option. The new install replaces the first one. The options in question are the setup token, your own certificate authority (CA), and your own server certificate, which differ in how much they leave to the tunnel stack's setup component. Since a later change means installing again, compare the three before the first deployment.